**Q: To keep paths short, I set `metadata.pluginRoot` in `marketplace.json` and listed only folder names. I assumed the root gets prepended. Why are the plugins missing in Claude Desktop?**

Claude Desktop on 3P doesn't add `pluginRoot` to a plugin's path, so plugins that depend on it don't appear on the **Plugins** page. Write each `source` as `./` followed by the full path from the repository's root, with forward slashes. For a plugin in `plugins/expense-policy`, `.claude-plugin/marketplace.json` looks like this:

```json
{
  "name": "acme-internal",
  "owner": { "name": "Acme IT" },
  "plugins": [
    {
      "name": "expense-policy",
      "source": "./plugins/expense-policy",
      "description": "Answers questions about Acme travel and expense policy"
    }
  ]
}
```

Repeat that for every plugin that relied on the shortened path.